Marguerite, Primary Owner of a manufacturer's Claude Enterprise organization, introduces new tools in stages. She has scheduled training on building documents, presentations and screen layouts in Claude for January 2027, and she doesn't want those options to appear for staff earlier.

She has a date to act on. Docs, Slides, and Design are artifact templates, the starting points users pick when they create an artifact. On Enterprise plans, these three turn on by default on October 15, 2026. To keep them off, she should go to Organization settings > Artifacts and turn off any she doesn't want under Templates before that date. She can handle each separately, for example leaving Docs on while switching off Slides and Design.

Team plans differ: Docs, Slides, and Design are on by default there, with no such date.